**`mcp-registry-auth` with an ECDSA P-384 key**

For HTTP authentication to the official MCP Registry (in preview), the `mcp-registry-auth` file can carry an ECDSA P-384 public key, marked `k=ecdsap384`. The key pair is generated on the `secp384r1` curve, and the public key is read in compressed form, converted to binary with `xxd`, and base64-encoded. Run this in the server project directory, then host the file at `/.well-known/mcp-registry-auth`.

```bash
openssl genpkey -algorithm EC -pkeyopt ec_paramgen_curve:secp384r1 -out key.pem

PUBLIC_KEY="$(openssl ec -in key.pem -text -noout -conv_form compressed | grep -A4 "pub:" | tail -n +2 | tr -d ' :\n' | xxd -r -p | base64)"
echo "v=MCPv1; k=ecdsap384; p=${PUBLIC_KEY}" > mcp-registry-auth
```